# Worked example: why Claude Code keeps asking Priya for permission

Priya clones her team's repository and opens it in the Claude Code CLI. The committed `.claude/settings.json` holds `allow`, `ask` and `deny` permission rules, and her organization's managed settings add `allow` rules of their own.

**First session.** She gets prompted for a tool that the shared file allows. The shared file's `permissions.allow` rules wait until she trusts the folder, and so do `permissions.additionalDirectories`, `extraKnownMarketplaces` and most `env` values. Until she does, prompts continue and plugins from a marketplace that the file declares don't arrive. The `ask` and `deny` rules are already active.

**After trusting the folder.** A different tool still prompts, because the project has an `ask` rule for it. Priya picks "Yes, and don't ask again", and the prompt later returns. Her answer was saved as an `allow` rule in her local file, `.claude/settings.local.json`, and an `allow` rule there can't outrank an `ask` rule from a project or managed file.

**Where the rule lands.** The CLI gave her no choice of file, since it writes these rules to the local file alone. A teammate who works in the VS Code extension sees an approval card with a choice of destination file. The project's shared file is one option, and picking it changes the rule for everyone.

**The organization's rules.** Priya also notices that tools allowed by her organization run alongside the ones she allowed. This is expected, because Claude Code merges `permissions.allow` across scopes. If her organization set `allowManagedPermissionRulesOnly`, that key would limit which of her own rules apply.